`@Claude connect` returns the code that pairs a Slack workspace with a Claude organization for Claude Tag. After installing the Claude app, post it in a channel with no other text:

```
@Claude connect
```

Choose a channel that belongs only to your workspace, because Claude can decline to reply in guest and shared channels. Alternatively, send `connect` on its own in a direct message with Claude. Give the returned code to the person who asked for the install. The code expires after 15 minutes.